Concert tours get planned by three hands in one booking agency's app: a venue finder, a transport scheduler held at a known-good revision, and the main assistant itself. Today the developer's own code relays messages among them.

Claude Managed Agents (beta, header `anthropic-beta: managed-agents-2026-04-01`) lets the main agent list its subagents in the CreateAgent body:

```json
"multiagent": {
  "type": "multiagent_20261001",
  "subagents": {
    "type": "enabled",
    "predefined_agents": [
      "agent_abc123",
      { "type": "agent", "id": "agent_def456", "version": 4 },
      { "type": "self" }
    ]
  },
  "workflows": { "type": "enabled" }
}
```

The three entry shapes match the three roles: a string ID for the venue finder, an object naming version 4 of the scheduler, and `{"type": "self"}` for the agent itself. In the object form, `version` is optional. The `predefined_agents` list is optional too, holds at most 20 entries, and is available on enabled `subagents` and enabled `workflows` alike.